**I'm new to our corporate setup. How can I tell whether Claude Code picked up my proxy and certificate settings before I send a prompt? I tried a debug flag and my terminal showed nothing extra.**

Starting Claude Code with debug logging is the right move:

```bash
claude --debug
```

The terminal looks unchanged because debug output isn't printed there. Claude Code writes it to a file named after the session, `~/.claude/debug/<session-id>.txt`. If you'd like the log somewhere easier to find, choose the location yourself with `--debug-file <path>`.

Open that file and look for the lines confirming that each certificate or key file loaded. This lets you check the network configuration before any request goes out, instead of learning about a mistake from a connection or certificate error later.